The Anytime Testing Machine (ATM) is Pratham's practice assessment system, which uses Claude to generate curriculum-aligned questions, digitize handwritten answers, grade them against structured rubrics and deliver personalized feedback. Anthropic's customer story on the education nonprofit stated a three-year goal for it. Pratham aimed to evolve the ATM into a learning and credentialing engine that recognizes competencies gained through non-linear pathways and is available to learners worldwide.